**Security measures for the text editor tool**

The Claude API text editor tool (`str_replace_based_edit_tool`) has access to the local filesystem, so the code that runs its commands needs safeguards. The developer's implementation should validate file paths to prevent directory traversal, where a path reaches outside the intended folder. It should also implement permissions checks and handle errors gracefully when a file operation fails.